Does the problem run across the workload, or is it a single turn? That question helps pick a control for Claude's reasoning on the Claude API. When one hard or routine turn needs an adjustment, steer thinking from the prompt. When hard questions get shallow answers, or everyday requests are too slow or too expensive, change the setting that determines how readily and how deeply Claude thinks: higher for the shallow answers, lower for the cost and delay. That setting is effort.